# Migration Note: Default Workspace Rows in Claude Platform Usage Reports

Teams moving reporting jobs from the legacy Usage and Cost API to the Usage and Cost Analytics API meet one labeling difference. It concerns the default workspace, the built-in workspace of every Claude Platform organization, which has no member list and cannot be renamed, archived, or deleted.

| Report source | How the default workspace is labeled |
| --- | --- |
| Legacy Usage and Cost API | `workspace_id` is `null` |
| Usage and Cost Analytics API | Its `wrkspc_` ID |

To join old data with new, replace the legacy `null` with the real ID. In Python, `null` parses as `None`:

```python
def normalize_legacy_id(workspace_id, default_workspace_id):
    if workspace_id is None:
        return default_workspace_id
    return workspace_id
```

## Getting the default workspace's ID

The ID looks like any other workspace ID, for example `wrkspc_01JwQvzr7rXLA5AGx3HKfFUJ`. It is available in several places:

- List Workspaces returns the default workspace when you pass `include_default=true`, and omits it otherwise.
- API responses carry it in the `anthropic-workspace-id` response header.
- A Developer API key scoped to the default workspace holds it in the key's `scope` field.

Get Workspace accepts the ID, so you can look the workspace up. Update Workspace accepts it too, but rejects a new name, so renaming the default workspace to get a friendlier report label is not an option.

## Matching keys to workspaces

Developer API keys come in two scopes. A key scoped to a workspace can access only that workspace's resources. A key scoped to the organization has no single workspace: the caller selects one by sending a workspace ID header on every Claude API request.